**The Reports tag of the Zoom Events API**

Reports is a Zoom Events API tag with seven operations, every one a GET, according to the Events reference in the partner-built Zoom plugin for Claude. Six of the seven share the prefix `/zoom_events/events/{eventId}/reports/`. The list below pairs the rest of each path with its operation ID, the name that identifies the operation in Zoom's OpenAPI document.

```
chat_transcripts                    ChatTranscriptsReport
custom_reports/{customReportId}     getCustomEventReport
event_attendance                    EventAttendanceReport
sessions/{sessionId}/attendance     SessionAttendanceReport
survey                              EventSurveyReportApi
ticket_registration                 EventRegistrationsReport
```